Mei-Ling does contract work integrating video calls into a clinic-scheduling app for Windows. With one customer, the app keeps returning 6603, and the error's name tells her nothing useful.

The name is `RESULT_UNKNOWN_ERROR`, but the partner-built Zoom plugin's troubleshooting guide for the Zoom Windows Meeting SDK v6.7.2.26830 gives it a specific meaning: the account is blocking the Meeting SDK application. The guide places 6603 in its table of OBF/anonymous join error codes, the group tied to 2026 enforcement, next to 503 and 504.

That placement can mislead, since 503 and 504 are about missing tokens. The description for 6603 mentions no token at all. For Mei-Ling, the documented cause is a block by the account against her application, so the word "unknown" in the name should not send her searching for a random failure.